A conference organizer asks Claude for a speaker deck and a PDF copy to send to attendees. An engineer on her team wonders which conversion command to expect and whether libraries have to be installed first.

According to the `pptx` skill in Anthropic's anthropics/skills repository, bare `soffice`, the LibreOffice command, hangs in the skill's sandbox. The skill provides a wrapper to use in its place:

```
scripts/office/soffice.py --headless --convert-to pdf deck.pptx
```

On installation, the skill says that `pptxgenjs` (the library that creates decks) and the icon tools `react-icons`, `react`, `react-dom` and `sharp` are preinstalled there. The script should call `require('pptxgenjs')` directly, with no install step first. Only if a `require` fails should `npm install pptxgenjs` or `npm install react-icons react react-dom sharp` be run.